The issuer behind a federation rule inherits a restriction from that rule's scope. In Claude Platform's Workload Identity Federation (WIF), an issuer is a registered OIDC identity provider, and OAuth callers of the Admin API cannot update one that backs a rule scoped to anything besides `workspace:developer` or `workspace:inference`. Examples of such scopes are `org:admin` and `workspace:manage_tunnels`. Anthropic suggests considering a separate issuer for the bootstrap rule, the rule a workload uses to start managing WIF, which leaves the issuers of workspace-scoped rules open to API updates.